**Q: We keep an approved list of desktop extensions for Claude Desktop, but I'd like to shut all of them off, approved ones included. Do I have to empty the list one entry at a time?**

Not if you are on the Enterprise plan. Under the desktop extension allowlist switch, found in Organization settings > Connectors on the "Desktop" tab, Enterprise organizations can choose "Block all desktop extensions". That option turns off installed desktop extensions, even those on your allowlist, and it stops new installs. It goes further than the allowlist alone, which turns off only extensions that aren't listed. The allowlist itself is available to Owners and Primary Owners on both Team and Enterprise plans, while this block-all choice is an Enterprise plan option.